**Code review: a memory version script for Claude Platform on AWS**

The script under review prints the content of one memory version, a single entry in a memory's change history, using the beta Retrieve a Memory Version endpoint.

```bash
curl https://aws-external-anthropic.$AWS_REGION.api.aws/v1/memory_stores/$MEMORY_STORE_ID/memory_versions/$MEMORY_VERSION_ID \
    -H 'anthropic-version: 2026-10-21' \
    -H 'anthropic-beta: agent-memory-2026-07-22' \
    --aws-sigv4 "aws:amz:$AWS_REGION:aws-external-anthropic" \
    --user "$AWS_ACCESS_KEY_ID:$AWS_SECRET_ACCESS_KEY" \
    -H "x-amz-security-token: $AWS_SESSION_TOKEN" \
    -H "anthropic-workspace-id: $ANTHROPIC_AWS_WORKSPACE_ID" \
    | jq -r '.content'
```

**Request: approved.** The region appears in both the host name and the `--aws-sigv4` string. The access key and secret go to `--user`, the session token travels in `x-amz-security-token`, and `anthropic-workspace-id` names the workspace.

**Redaction handling: change requested.** The `jq` step assumes that a successful response always has text in `content`. A redacted version is still retrieved successfully, but `content` is `null`, as are `path`, `content_size_bytes`, and `content_sha256`. Include `redacted_at` in the output, since that field tells you whether redaction occurred:

```bash
jq '{redacted_at, content}'
```

**Deleted memories: comment.** The author proposed skipping any version whose memory has been deleted. That skip is unnecessary, because versions are owned by the memory store and remain after the memory is gone. The script should not treat them as permanent, though. Retention is promised for at least the version retention period after each version was written, and deleting the store itself ends that promise.